**Live text on screen, a full record in the database**

Sofia's language-practice app shows Claude's replies as they are written and also saves each conversation so learners can review it. She has been gluing fragments into a string herself before every database write.

The Claude Python SDK assembles the message for her. After the loop over `stream.text_stream` completes, she calls `stream.get_final_message()`, still inside the `with client.messages.stream(...)` block. The variables `client`, `model` and `messages` are her SDK client, model name and conversation:

```python
with client.messages.stream(
    model=model,
    max_tokens=1000,
    messages=messages
) as stream:
    for text in stream.text_stream:
        # Send each chunk to your client
        pass

    # Get the complete message for database storage
    final_message = stream.get_final_message()
```

Learners get real-time streaming, meaning text delivered chunk by chunk. Sofia gets `final_message`, a complete message object for database storage, further processing or application logic.